**Q: I've shipped Electron apps before, and I assume the only real danger with Zoom Meeting SDK raw data is that it slows things down. Am I missing anything?**

Performance is one of three risks, so two are missing from your list. The Raw Data Pattern page for the Electron Meeting SDK, in the partner-built Zoom plugin of the anthropics/knowledge-work-plugins repository, names the following risks for raw data flows. Performance overhead arises if frame handling is not bounded. Sensitive data exposure is a risk if raw buffers are not protected. Version mismatch risks exist in native addon dependencies. The first two come with conditions attached, namely unbounded frame handling and unprotected buffers, while the third concerns the versions of the native addons that your app depends on.